**Q: Our help content is stored outside Zoom. How would I get it into Zoom Virtual Agent, and which Zoom plugin skills are involved?**

The matching use case is the Virtual Agent Knowledge Base Sync Pipeline, listed in the `zoom-general` skill of the partner-built Zoom plugin in Anthropic's knowledge-work-plugins repository. It syncs external knowledge content into Zoom Virtual Agent in one of two ways: web sync or custom API connectors. Three skills are needed for it: `virtual-agent`, `zoom-rest-api` and `zoom-oauth`. The file linked for this scenario is `use-cases/virtual-agent-knowledge-base-sync-pipeline.md`.